The `marketing-monday` skill belongs to Anthropic's Small Business plugin, published in the anthropics/knowledge-work-plugins GitHub repository. A skill here is a set of written instructions that Claude follows for one business task. This one delivers a weekly growth briefing as a single merged page. The page covers whether the growth engine is working, what customers are saying in public and in private, what competitors actually changed, and the three growth actions worth taking this week.